A busy engineering director at a retail bank has limited time to review an assessment of her team's AI agents. She wants the conclusions, the weak spots, and a sense of what still depends on other people.

The audit step of Anthropic's single-agent-loop-kit ends with a check-in that uses the layout in the skill's `SKILL.md`. Under the heading Found, Claude gives her three things. First is the verdict table, one line per subagent with the single strongest piece of evidence; a verdict is the decision about an agent, such as `fold`, `merge:<other>`, `as-tool` or `keep`. Second are the verdicts Claude is least sure of. Third is how many questions only an owner can answer are open, with a note that they are in `PLAN.md`.

The check-in also has a Recommend part and a Need part, which asks her to confirm the verdicts.